Bash tool pricing on the Claude API starts with the tool's definition, which adds 325 input tokens on Claude 4.7 and later models and Claude Mythos Preview, and 244 input tokens on Claude 4.6 and earlier models. The per-model tool use system prompt, present whenever any tool is provided, is charged besides. On Claude Sonnet 4.6 with `tool_choice` `auto`, the two come to 741 tokens (244 plus 497). Command output on stdout and stderr, error messages and large file contents consume further tokens.